An IT director is asked to approve letting employees carry their Claude Desktop history to new computers, and he wants to understand what happens to the file before he says yes. The feature in Claude for Government is **Export and import between computers**, which is off by default and lets members export a zip file on one machine and import it on another.

Three points matter before turning it on. The zip file is not encrypted. Members decide for themselves where to save it. And the file does not pass through the Claude for Government service. Because the zip holds data such as chats, Cowork tasks, files, projects, and memory, the director can weigh those points before enabling it in the admin portal.